Alexa+ accesses Claude through Amazon Bedrock. Anthropic stated this when it announced that its Claude models are helping power Amazon's Alexa+. Amazon Bedrock is therefore the route by which Alexa+ reaches the Claude models, in a collaboration that Anthropic counts as part of its ongoing partnership with Amazon.